A big file frame traveling over a slow network link to an AI security server can time out, because transmission time is part of the budget. In Inference hooks for Claude Enterprise, where that server returns allow or deny verdicts to Anthropic, file frames don't use the prompt timeout. They have a dedicated limit that starts at 10,000ms, which is also its maximum, and can be lowered as far as 1ms. Its name is **File verdict timeout (ms)**.